**A mature harness rarely breaks history in just one way**

After many additions, code that builds Claude API requests may re-render the system prompt, alter the opening message and strip a reminder, all in one request. On models with preserved thinking, such as Claude Fable 5.1 and Claude Haiku 5.5, any of these edits invalidates the `thinking` blocks after it. Planning by break pattern does not suit this case. Run `prefix_diff.py` on the two requests where each conversation first broke, put the printed edits in priority order and repair each separately. The task unit is that printed entry, the attribution line.